**Q: Can I send a follow-up message to a session that's out of budget, so it's waiting there for when I top it up?**

No. While a Claude Managed Agents (beta) session is at or over its budget, the hard spend cap set at creation, any event that would start new work is rejected. That includes `user.message`. You get a 400 error naming the events the session does accept, called settle events because they resolve work already in progress:

- `user.tool_confirmation`
- `user.tool_result`
- `user.custom_tool_result`
- `user.interrupt`

Change or remove the budget with a session update first. An accepted update automatically resumes the work that the budget paused.